"Agents and workflows" is the last topic module of the Claude Academy course "Claude with Google Cloud's Vertex AI", followed only by the Final assessment. After a lesson with the same title as the module, it covers Parallelization workflows, Chaining workflows, Routing workflows, Agents and tools, Environment inspection and Workflows vs agents. The Quiz on agents and workflows closes it.